Suppose a ticket reading "optimize website performance" is dragged into the in-progress column of a Kanban board. Claude needs the code and the right tooling to act on it. The application's back end starts a run that points to a developer-configured sandbox environment with Lighthouse and Puppeteer already installed, and the GitHub repo is mounted into the container. In Claude Managed Agents, such a run is called a session.